**What Claude Cowork Is**

Claude Cowork is Claude working directly with a person's files, folders, and apps. It reads them, edits them, and produces real outputs. A conversation with Claude becomes a working session in which the roles are divided: the person describes the task, Claude plans it and carries it out, and the person steers as the work moves forward.

Cowork is meant for multi-step work that someone wants to delegate. Research, documents, and browser tasks are typical examples. Its intended users are knowledge workers who spend much of the day moving information between files, apps, and tools, and who want Claude to take on real jobs made of several steps.

An end-to-end delegation in Cowork has four stages for the person:

1. **Write the prompt.** This is the description of the task that Claude will plan from.
2. **Answer clarifying questions.** The person responds to what Claude asks about the task.
3. **Steer mid-task.** The person redirects the work while it is still underway.
4. **Review the deliverable.** The deliverable is the finished output, and the person checks it at the end.

Take an analyst who needs to turn a folder of meeting notes into one summary document. In Cowork she describes the summary she wants and answers Claude's questions about it. While Claude works through the notes, she asks for more attention to open decisions. She then reads the finished document. Claude did the planning and execution, and she directed the work at the start, in the middle, and at the end.